A team comparing Claude models at various effort levels still has untested pairings on its list, yet the projections put none of them below the cost of the pairing that currently leads. If the extension trigger is also silent, the comparison is finished and the leader, known as the incumbent, is the result. Remaining untested pairings are not a reason to continue. This is how the model×effort walk in an eval-driven cost-reduction search ends by its own logic.